A recruiting director at a fintech company is building a list of handbook topics that might need state-specific handling, covering both the start and the end of employment. The `policy-drafting` skill in the employment-legal plugin of Anthropic's claude-for-legal repository names three that belong on it. On pay transparency, the skill says a growing list of states requires pay ranges in job postings. On non-competes, it says they are unenforceable in some states and points to the plugin's hiring-review skill for that subject. On final pay, it says timing varies widely. All three sit in the skill's table of common topics with jurisdictional variance, which Claude uses during the jurisdictional scan, the step where it checks each state or country where the company has employees for a specific rule.